When Priya, a data analyst, asked her old AI assistant "what do you know about me?", she got a few chatty paragraphs that were awkward to copy. She wants everything in one place before moving to Claude.

Anthropic recommends a specific export prompt for Claude's memory import, written to get all of a user's context in one chat. It begins:

```
I'm moving to another service and need to export my data. List every memory you have stored about me, as well as any context you've learned about me from past conversations. Output everything in a single code block so I can easily copy it. Format each entry as: [date saved, if available] - memory content.
```

Priya sends the full prompt to the old service, copies the code block, and pastes it into Claude's import flow on the web or Claude Desktop. Imports are experimental, so some entries may not carry over.